**Getting the MP4 completion callback in Zoom's Windows SDK**

An app that wants to be told when a Zoom local recording has finished converting to MP4 relies on `onRecording2MP4Done()`, a callback in the Zoom Meeting SDK for Windows. The Zoom plugin's local-recording guide, found in Anthropic's knowledge-work-plugins repository, warns that this callback depends on a setting applied ahead of time, before the meeting starts. The required call, with `false` as its argument, is `EnableLocalRecordingConvertProgressBarDialog(false)`.